`take_finished(seconds)` is an application helper in Anthropic's Python loop for async tools on the Claude Messages API. It gathers late results, the final `tool_result` blocks of calls first answered with `"status": "running"`. The dict `running` maps each `tool_use` id to a future.

```python
futures.wait(running.values(), timeout=seconds, return_when=futures.FIRST_COMPLETED)
for tool_use_id, future in list(running.items()):
    if future.done():
        del running[tool_use_id]
        # build this call's final tool_result
```

The wait ends when any call finishes or the timeout passes, and then every finished future is removed. Calling it with 0 skips the waiting and returns only what has already completed.